`matter-close`, a skill in the litigation-legal plugin of Anthropic's claude-for-legal repository, supplies a fixed template for the closing block that Claude appends to a matter's `matter.md` file:

```markdown
---

## Closed [YYYY-MM-DD]

[Resolution summary in one paragraph. Pointer to the final history entry for detail.]
```

The block opens with a `---` divider. A dated `## Closed` heading follows, and under it come a resolution summary of one paragraph and a pointer to the final history entry, which is the last entry the skill appends to the matter's `history.md`.